**`runner.params[:messages]` (Anthropic Ruby SDK, beta tool runner)**

`runner.params[:messages]` holds the conversation so far in the Anthropic Ruby SDK's beta tool runner, which is created with `client.beta.messages.tool_runner` and executes tools automatically. Tool calls and their results are included. The runner works on a copy: it copies the `messages` array that it is created with, and also one assigned with `runner.params = …`. Your own array therefore stays as it was.

```ruby
runner.each_message do |message|
  puts runner.params[:messages]
end
```